Mei is a backend developer adapting an agent container for her team. She is estimating the job and wonders whether she must write her own code to keep the connection alive, stream events and give the agent file tools.

The `Dockerfile` in the self-hosted sandbox of the MongoDB Atlas cookbook for Claude Managed Agents (anthropics/claude-cookbooks) shows that she does not. It defines the per-session image with a pinned version of the `ant` command-line tool, sets `WORKDIR /workspace`, and uses `ENTRYPOINT ["ant","beta:worker","run", …]`.

With that entrypoint, the `ant` CLI takes on the worker's duties itself. It owns the heartbeat, the backlog reconcile, SSE (the server-sent event stream), and the built-in toolset of `bash`, `read`, `write`, `edit`, `glob` and `grep`. It also performs the force-stop of the work item when it exits.